`blocked_domains` lists the domains that Claude's web fetch tool must never fetch from, and its counterpart `allowed_domains` lists the only domains that the tool may fetch from. Both are optional arrays in the tool definition of a Claude Messages API request. A definition uses one or the other, because `blocked_domains` cannot be combined with `allowed_domains`. The following entry excludes one domain:

```json
{
  "type": "web_fetch_20250910",
  "name": "web_fetch",
  "blocked_domains": ["private.example.com"]
}
```